# Pre-flight checklist before attaching a CMEK key on Claude Platform on AWS

On Claude Platform on AWS, a customer-managed encryption key (CMEK) gets no separate test, because this platform has no **Verify** step. Any problem with the key first appears when you attach it to a workspace, so go through these items beforehand.

**The key**

- [ ] It is enabled.
- [ ] It is a single-Region key.
- [ ] It is in the same AWS account as the workspace.
- [ ] It is in the same region as the workspace.

**Your own permissions**

- [ ] The principal you're signed in as holds `kms:DescribeKey`, `kms:Encrypt`, and `kms:Decrypt` on the key.

**Workspace coverage in the key policy**

What you check here depends on how the policy is written.

- [ ] If the policy lists workspaces, this workspace appears in every one of those lists. Add it wherever it's missing.
- [ ] If the policy doesn't list workspaces, its `aws:SourceArn` condition matches this workspace's ARN. When the two disagree, correct the mismatch and leave the condition in the policy. Don't remove it.

**Order of operations for a new workspace**

- [ ] If the policy lists workspaces, you are not selecting the key during workspace creation. Such a policy can't name a workspace that doesn't exist yet, so attaching the key at that point fails.

For a new workspace under a policy that lists workspaces, create the workspace with no key, add it to the key policy once it exists, and then attach the key.